**Q: An employee built a weekly scheduled task in the unified Claude experience instead of in Cowork directly. Will those runs ever reach a compliance export?**

Yes. The Compliance API's remote session list, available to Claude Enterprise organizations, returns cloud runs of Cowork scheduled tasks, and tasks that users create in the unified Claude experience count among them. Call it with a Compliance Access Key that has the `read:compliance_user_data` scope.

Check one thing before you treat the export as complete: whether the task is a Claude Code cloud scheduled task, which a user creates by adding, for example, a repository. The remote session list does not return most runs of those tasks.